A team behind an automated code-refactoring product runs on Claude Opus 4.6 and is considering Claude Opus 4.7. An engineer notices that the listed prices match and proposes changing the model name to `claude-opus-4-7` and shipping the same day.

The price observation is right. Claude Opus 4.7 launched on April 16, 2026 for complex reasoning and agentic coding, at $5 / $25 USD per MTok (million tokens), identical to Claude Opus 4.6.

The same-day swap needs more care, for two reasons. Claude Opus 4.7 has an updated tokenizer, the component that splits text into tokens. It also includes API breaking changes compared with Opus 4.6. As one thing to check, setting `temperature`, `top_p` or `top_k` to a non-default value returns a 400 error on Opus 4.7. The team should review Anthropic's migration guides before upgrading.